A florist is drafting interview questions for a role that involves running wedding orders, and some applicants have never done that work. She wonders whether to ask about their past or pose imagined scenarios. The question writing tips in the job-post-builder skill of Anthropic's small-business plugin distinguish two types. Behavioral questions, which begin like "Tell me about a time...", surface real evidence rather than hypotheticals. Situational questions, which begin like "What would you do if...", are fine for roles where the candidate has no prior experience in that specific domain. The florist can therefore use behavioral questions wherever an applicant has real events to draw on, and she can turn to a situational question about wedding orders for someone who has never handled them.